Between a single AWS region and global routing, Claude in Amazon Bedrock has a middle option: routing across several regions that share a geography. For example, requests can be routed across multiple EU regions. The Amazon Bedrock mechanism for this is the inference profile, and the geographies to choose from are AU, EU, JP, and US.